`apiKeyHelper` takes a string holding a shell command line, whose output Claude Code sends as the credential for model requests:

```json
{
  "apiKeyHelper": "/bin/generate_temp_api_key.sh"
}
```

The key is allowed in any settings file: user, project, local, or managed. It is unset by default, in which case no helper runs. In interactive sessions, a command that comes from project or local settings doesn't run until you accept the workspace trust prompt.